**Launcher contract: engine path and environment variables**

The launcher contract for a corporate launcher says that the launcher runs the Claude Code engine at the path that Claude Desktop on 3P passes to it, and not another copy of Claude Code. The launcher also needs to pass on the environment variables that it receives for a Code session. Dropping them has two effects: Claude Code misses some of the keys classed as "Always applied", and some Claude Code features that those variables turn off remain on.